Spending $2.92 USD per attempt yielded a score of 90.1% in one of Anthropic's internal agentic-coding measurements. The cost was roughly 2.1 times that of Claude Opus 5.5 at `high` working alone, and the result fell about on the curve Opus 5.5 traces as its effort changes, so extra effort would have bought about as much. The setup was the advisor strategy: Opus 5.5 ran the loop and called Claude Fable 5.1 around 1.4 times per attempt, with no advice given in 4% of attempts.